**Q: Memory tool: how does Claude swap one bit of text for another? And can it just remove text?**

Both jobs use `str_replace`, one of the commands your application implements for the Claude API memory tool (`memory_20250818`). It names the file in `path`, the text to find in `old_str`, and the replacement in `new_str`:

```json
{
  "command": "str_replace",
  "path": "/memories/preferences.txt",
  "old_str": "Favorite color: blue",
  "new_str": "Favorite color: green"
}
```

For removal, Claude leaves `new_str` out. The field is optional, and without it your handler deletes `old_str` and puts nothing in its place, so don't treat a missing `new_str` as invalid input. When the edit works, the recommended reply is `"The memory file has been edited."`, followed by a snippet of the edited file with line numbers.